The Cloudflare connector for Claude comes with interactive apps in addition to its access to the Cloudflare API. They do two things: they draw a diagram of the user's Worker, and they let the user query their D1 databases. Workers and D1 are both among the Cloudflare resource types that the connector can read, create, update or delete.